**Where are our credits and seats actually held in Claude for Government, and who creates that?**

They live in a billing account. In Claude for Government, the billing account is where your agency's credits and seats are kept, and Anthropic sets up one or more of these accounts with your agency. Each organization, meaning a group of users who share a pool of seats and a set of policies, is linked to exactly one billing account. Tenant administrators, who manage the agency's overall deployment, then divide each account's seat pool among the organizations that it funds.